Two things are easier for Claude to learn from finished work: the style in which a legal team writes its comments and the severity it assigns to particular issues. A team that wants Claude to pick these up while building a contract review Project can hand over examples of completed reviews. These sample redlines or review comments are helpful, though a Claude Project can be set up without them.